**Design note: one per-session worker contract across Python, TypeScript and Go**

Our Claude Managed Agents (beta) self-hosted environment starts one container per claimed work item. Whichever SDK an image uses, its entrypoint services that item through `EnvironmentWorker` with `/workspace` as the working directory, and converts interrupt and terminate signals into cancellation.

**Python** imports `AsyncAnthropic` from `anthropic` and `EnvironmentWorker` from `anthropic.lib.environments`. The client gets no credential, since the per-session work secret is what the worker uses.

```python
async with AsyncAnthropic() as client:
    task = asyncio.create_task(EnvironmentWorker(client, workdir="/workspace").handle_item())
    loop = asyncio.get_running_loop()
    for signum in (signal.SIGINT, signal.SIGTERM):
        loop.add_signal_handler(signum, task.cancel)
    with contextlib.suppress(asyncio.CancelledError):
        await task
```

**TypeScript** cancels through an abort controller. Handlers registered with `process.once` for `"SIGTERM"` and `"SIGINT"` run `() => controller.abort()`, and the work runs as:

```typescript
new EnvironmentWorker({ client, workdir: "/workspace", signal: controller.signal }).handleItem()
```

**Go** cancels through a context obtained from `signal.NotifyContext(ctx, os.Interrupt, syscall.SIGTERM)`, then calls:

```go
environments.NewEnvironmentWorker(client, environments.EnvironmentWorkerOptions{Workdir: "/workspace"}).HandleItem(ctx, environments.HandleItemOptions{})
```

**Memory settings.** For sessions with attached memory stores, every image syncs each 10 s and only logs the deletes it would make:

| SDK | Settings |
|---|---|
| Python | `memory_sync_interval=10, memory_sync_deletions="log_only"` |
| TypeScript | `memorySyncIntervalMs: 10_000, memorySyncDeletions: "log_only"` |
| Go | `MemorySyncInterval: 10 * time.Second, MemorySyncDeletions: environments.MemorySyncDeletionsLogOnly` |

The Go field must be set explicitly. It has enabled, log-only and disabled constants, and an unset `MemorySyncDeletions` equals the zero value `environments.MemorySyncDeletionsEnabled`, which deletes from the store.